**If Cowork runs on Anthropic's servers, how does it edit files on my hard drive? Can it see everything?**

It can't see everything. A Claude Cowork cloud session reads and writes local files through the Claude Desktop app, under three conditions. The files must be in folders you've connected, the desktop app must be open on that computer, and access follows the permissions you've already set.

These conditions also hold when you work from web or mobile, since local file access there passes through the desktop app. If you close the app, the session isn't stopped. It keeps running in the cloud but can't reach your local files.